Because a linked Google Cloud project can't be unlinked on your own, confirm the signed-in Anthropic organization before connecting one for Enterprise Frontier Safeguards (EFS). This applies to platforms offering the beta feature to end customers on Claude models on Google Cloud (Google managed). Connecting involves picking **Google Cloud**, typing the project ID, running the gcloud commands you're shown, and clicking **I've granted access**. You finish by choosing **Customer use** and clicking **Verify**. The whole flow opens from **Link account**, under **Linked accounts** in the Verification Portal at portal.anthropic.com.